`topaz-video-upscale` in QuickDesign is priced per second of video, with the rate set by resolution. The QuickDesign skill in the claude-plugins-community repository lists three rates for this Topaz upscaling model: 720p costs 1 credit per second, 1080p costs 2 credits per second, and 4K costs 8 credits per second. The skill writes these as `720p=1cr/s`, `1080p=2cr/s` and `4k=8cr/s`, under the pricing type `per_second`.